The children/minors and education overlays are two sector-specific lists of regimes in the launch-review skill of Anthropic's product-legal plugin (claude-for-legal repository). Children/minors lists COPPA (US operators of services directed to children under 13 or with actual knowledge), CA AADC and state age-appropriate design codes, platform age ratings (ESRB, PEGI), addictive-design scrutiny (NY Safe for Kids Act, CA SB 976 and analogs) and FTC endorsement guides for kid-directed influencers. Education lists FERPA (if a school or school-acting service provider), state student-privacy laws (NY Ed Law 2-d, IL SOPPA, CA SOPIPA + AB 1584) and COPPA if K-12 data under 13 is involved.